A game developer asks her coding assistant to run a full asset build, which takes a long time. She remembers long shell commands being cut off partway and wonders whether she must run such builds herself in another window.

Claude Code 2.0.19 changed how Anthropic's terminal coding tool treats this case. Beginning with that version, long-running bash commands are moved to the background automatically instead of being killed. A slow build like hers therefore keeps running where an earlier version would have ended it.

The behavior is customizable through one variable:

```
BASH_DEFAULT_TIMEOUT_MS
```

If the default handling does not fit the length of her builds, that is the name to set. On an installation older than 2.0.19, she would need to update Claude Code to get auto-backgrounding.